**Why an npm installation of Claude Code showed a deprecation notification**

People who had installed Claude Code through npm began to see a deprecation notification with version 2.1.15, released January 21, 2026. The notice applied to npm installations specifically. It offered two ways forward: reading the setup instructions for other installation options, or running a single command, `claude install`.